On her first attempt to reach Claude Code from her tablet, a graduate student saw a yes-or-no question, answered no out of caution, and landed back at her shell prompt. She wondered whether she had locked herself out.

She had met the one-time confirmation for Remote Control, the Claude Code feature (Pro, Max, Ultra, Team, and Enterprise plans) that lets another device continue a local session. Until it is accepted, `claude remote-control` explains what it does and asks `Enable Remote Control? (y/n)`. Answering `y` starts the server. Declining makes Claude Code exit without starting it, and the question returns on the next run.

The `/remote-control` command inside a session shows a dialog instead. **Enable Remote Control** accepts and connects. Choosing **Never mind** or pressing Esc leaves the session unconnected, and Claude Code asks again the next time she runs `/remote-control`.